A Slack workspace admin at a retailer, Lucia, is trying to match people's usage of Claude in Slack against her member directory. The Slack-related columns in her report are all empty.

She is reading the Claude API's legacy Get Per-User Token Usage endpoint, `GET /v1/organizations/analytics/user_usage_report`, which requires a Claude Enterprise plan and a `read:analytics` key. For Claude Tag (Claude in Slack), rows have three fields, each populated only when it is in `group_by[]`: `claude_tag_category` (such as `dm`), `claude_tag_user_id` (a Slack user ID like `U0123ABCDEF`, not a claude.ai user ID) and `slack_channel_id` (like `C0123ABCDEF`). Lucia adds `group_by[]=claude_tag_user_id`, which cannot be combined with `group_by[]=rbac_group_id` or the `rbac_group_ids[]` filter.

This report leaves out Claude Tag usage in Slack channels. It includes one-to-one direct messages only for members who have connected a Claude account. New integrations should use `GET /v1/organizations/analytics/usage`.